# How to move from a credentials file to in-app Google sign-in

These steps are for administrators of Claude Desktop on 3P with Google Cloud's Agent Platform (formerly Vertex AI) whose devices currently use a service-account key set in `inferenceVertexCredentialsFile`. In-app Google sign-in lets each user authenticate with a Google account instead.

1. **Deploy both OAuth client keys.** Set `inferenceVertexOAuthClientId` along with `inferenceVertexOAuthClientSecret`. One key alone doesn't produce the **Sign in with Google Cloud** page.
2. **Know which credential wins.** If `inferenceVertexCredentialsFile` is still configured next to `inferenceVertexOAuthClientId`, and `inferenceCredentialKind` is unset, the app chooses Google sign-in. It ignores the file and logs a multi-credential warning.
3. **Tell users what they are approving.** The default scope request is `openid`, `email`, `profile` and `https://www.googleapis.com/auth/cloud-platform`.
4. **Keep a way back.** To make the app use the file again, either set `inferenceCredentialKind` to `vendor-profile` or take the OAuth client keys out.

After the move, two events send users back to Google, and they look different on screen.

| Event | What the app does |
| - | - |
| The stored refresh token expires or is revoked | It displays a **Sign in again** prompt, and a click on it reopens Google's consent flow in the browser. |
| You deploy a new OAuth client ID | It clears the stored refresh token and shows the sign-in page at the next launch. |

Announce a client ID change ahead of time, because users who receive it have to sign in once more.